Race directors on a marathon-logistics platform see the same "unsuccessful" badge on two aid-station plans. One plan simply ran out of revisions, while the other was paired with a checklist that contradicts the request.

Claude Managed Agents (beta) separates these cases in the `result` of the `span.outcome_evaluation_end` event, which reports on an outcome, a task that a grader scores against a rubric. Both cases end with the session `idle`.

`max_iterations_reached` means the allowed iterations are used up. One final acknowledgment turn follows before the session goes idle, and no further evaluation runs. A higher `max_iterations`, up to 20, gives a later outcome more cycles.

`failed` is returned when the rubric does not apply to the deliverables, for example if description and rubric contradict each other. That badge should send someone to fix the description or rubric.